**What OpenSSL command produces the CA for the "Your own CA" option of a Claude Enterprise MCP tunnel?**

Make a new, empty directory, change into it, and run this in bash or zsh with OpenSSL 3:

```bash
(umask 077; openssl req -x509 -newkey ec -pkeyopt ec_paramgen_curve:secp384r1 \
  -pkeyopt ec_param_enc:named_curve -nodes -sha384 -days 1825 -keyout ca.key -out ca.crt \
  -config <(printf '%s\n' '[req]' prompt=no distinguished_name=dn x509_extensions=ca \
    '[dn]' 'CN=MCP Tunnel CA' '[ca]' basicConstraints=critical,CA:TRUE,pathlen:0 \
    keyUsage=critical,keyCertSign,cRLSign subjectKeyIdentifier=hash))
```

It writes two files: `ca.crt`, the certificate authority's certificate, and `ca.key`, its private key. The key is an elliptic curve key on `secp384r1`, the signature uses SHA-384, the common name is `MCP Tunnel CA`, and validity is 1825 days. Use this CA for that single tunnel only, because its key goes into the deployment.